**Keeping a Zoom Windows SDK app running until `WM_QUIT`**

After authenticating, a Zoom Windows Meeting SDK app still has to process Windows messages for callbacks to arrive, and it has to stop when a quit message shows up. One way is to remove messages with `PeekMessage(..., PM_REMOVE)`, set an exit flag and break on `WM_QUIT`, do other work, and sleep 100 milliseconds each time around. That is the design of the main application loop, `while (!g_exit)`, in the complete example of the Zoom plugin's Windows message loop guide (anthropics/knowledge-work-plugins). Its inner part:

```cpp
while (PeekMessage(&msg, NULL, 0, 0, PM_REMOVE)) {
    if (msg.message == WM_QUIT) {
        g_exit = true;
        break;
    }
    TranslateMessage(&msg);
    DispatchMessage(&msg);
}
```